**Decision guide: matching a situation to a part of the Elastic plugin for Claude**

The Elastic plugin for Claude contains several skills and two MCP servers. This guide matches four situations to the component that the plugin's listing on claude.com describes for them.

**An Elastic Cloud organization needs to be onboarded.** Use `cloud-onboarding`. It sets the Cloud context and API key of the `elastic` command-line tool (CLI) and establishes a default region. It then invites users and assigns them Serverless project roles, either predefined or custom.

**An operator reports that an Elasticsearch cluster is yellow or red.** Use `elasticsearch-cluster-health`, which diagnoses a cluster whose status is not green. Unassigned shards and allocation failures are also reasons to use it. The skill surfaces one cause, the single most likely, and pairs it with remediation.

**Someone wants to know why an anomaly score is high or low.** Use `elasticsearch-anomaly-detection-explainer`. Its subject is Elasticsearch machine learning (ML) anomaly detection: the scores, the behavior of the model and the interpretation of results. Questions about how the model learns or what the numbers mean go to it as well.

**An administrator asks which hosts the plugin's MCP servers reach.** The answer depends on the server. "Elastic Docs" connects to www.elastic.co, and "Elastic" connects to mcp.elastic.co.